The system prompt of a Claude Managed Agents (beta) agent can serve as a debugging aid. Add logging instructions to it so that the agent summarizes two things: what it did and what it found. This technique sits alongside checking the session's `session.error` events and reviewing tool results when you investigate unexpected agent behavior.